**One benchmark at a time: how workload changes the price of speed**

Anthropic measured two ways to speed up a Claude Opus 5.5 agent on the Claude API. One lowers effort from the default `medium` to `low`. The other stays at `medium` and adds time cues: a sentence saying that time matters and an elapsed-seconds clock on each request. "Typical" below is the median of per-task ratios.

**DRACO (deep-research tasks).** A single agent at `low` took 84% less time on the typical task and lost 13.3 points against `medium`. Time cues kept it 9.2 points above `low`. A team, meaning a lead agent able to start helpers, began from a different baseline: about half the single agent's typical time and 3.3 points lower. Cues then trimmed its typical time by 17%, its typical cost by 20%, and its score by 1.6 points.

**Humanity's Last Exam (expert questions with exact answers).** At `low`, the single agent saved 30% of typical time for 3.4 points, and time cues scored 2.5 points above `low`. The cues acted mainly on a few very long questions: average time fell 43% and average cost 37%, against 14% and 9% for the typical question. The team's typical time shifted by 3% at most, with no clear score change.

**Physics set (70 research-level problems).** Moving to `low` cost 14.0 points for 47% less typical time. Time cues at `medium` scored 11.0 points higher than `low`.

**Across all three.** For the single agent, `low` effort saved more time and cost than the cues and lost more score. With cues, the typical task lasted 1.2 to 3.2 times as long as at `low`.